**Spreading long-running sessions over several hosts**

A long-running session in the Claude Agent SDK lives in a particular subprocess inside a particular container, so its later requests need to land on that container again. When one host is not enough, deploy a pool of containers with a load balancer in front and make the routing sticky per session. Requests then continue to hit the same running subprocess until an eviction or a container restart ends that arrangement. The technique for this stickiness is consistent hashing, keyed on `sessionId`.